**Q: I know I can swap tools on a live Managed Agents session. Can I swap the model or add a skill the same way?**

No. Once a Claude Managed Agents session exists (beta, header `managed-agents-2026-04-01`), just two parts of its agent configuration can change: `tools` and `mcp_servers`. The `model`, `system`, and `skills` values can't be edited on an existing session.

You can still run a session whose values differ from the saved agent's, but you make that choice up front. Pass agent configuration overrides for `model`, `system`, or `skills` in the request that creates the session. If you discover partway through that you need a different model or skill set, create a new session with the override that you want.